**Decision guide: `/login`, `/mcp`, or just retry? Authentication messages in Claude Code**

The right response depends on which credential failed.

**Run `/login` when your Claude Code login is the problem.**

- `OAuth token does not meet scope requirement: user:profile`: your stored token is older than a permission scope that a newer feature needs. A fresh `/login` supplies the current scopes, and logging out beforehand is unnecessary.
- `claude.ai rejected the session token. Run /login, then reconnect.`: `/mcp` lists the claude.ai connector as `session token rejected`. Claude.ai refused your login token, so authorizing the connector again won't help.

**Run `/mcp`, select the server and authenticate from its menu when a remote MCP server refused a tool call.**

- `MCP server "<name>" needs you to sign in again (run /mcp to re-authenticate)`: a server you sign in to from Claude Code, claude.ai connectors included, rejected the credential mid-session, for instance after a token expired.
- `MCP server "<name>" needs additional permissions (scope: "<scope>") — run /mcp to re-authenticate`: the server answered with HTTP 403 `insufficient_scope`. The scope it names may already be listed on your token.

**Retry first when the credential couldn't be read.**

- `Couldn't read the stored credentials for MCP server "<name>", so the request didn't run.`: Claude Code failed to read the store holding your OAuth MCP sign-ins. Those sign-ins are unchanged, so try again once the store is readable.
- Should the server report that it needs authentication after the retry, Claude Code found no usable sign-in for it. Sign in interactively with `/mcp` in a session or `claude mcp login <name>` in your shell.